A product manager runs the Claude Platform area for a ski resort's snow-report generator. She changes its settings and adds teammates without trouble, but she can't attach the automation account that the scheduled job needs.

She holds Workspace Admin, the role that manages a workspace's settings and members. Adding a service account takes more: it also requires the organization developer or admin role. The person doing it must be an organization admin, or an organization developer who is a Workspace Admin in that workspace.

That person opens the Service accounts page in the Claude Console (`platform.claude.com/keys/service-accounts`) and selects **Add to workspace**, either in the account's menu or on the account's own page. Filtering the list by workspace shows which service accounts are in the snow-report workspace.